Task 3 (Valuation Analysis) of Anthropic's initiating-coverage skill, part of the financial-services repository, has a fixed set of deliverables. One is a markdown file holding the written analysis:

```
[Company]_Valuation_Analysis_[Date].md
```

The rest consists of four tabs added to the workbook that Task 2 already created, `[Company]_Financial_Model_[Date].xlsx`: a DCF (discounted cash flow) tab with calculations, a sensitivity analysis tab, a comparable companies tab and a valuation summary tab. The skill permits nothing beyond these, so completion summaries and extra documents are ruled out.